**Tutorial: a terminal batch browser with the Anthropic Ruby SDK**

This small tool shows Claude API message batch IDs one screen at a time, then streams a reply from Claude Opus 5.6.

**Step 1: Page on a keypress.** List methods in the Claude API are paginated. The SDK's `page.auto_paging_each` would fetch later pages on its own, which suits an export. A browser should pause between pages, so it uses the more granular pair `#next_page?` and `#next_page`.

```ruby
anthropic = Anthropic::Client.new
page = anthropic.messages.batches.list(limit: 20)

loop do
  page.data&.each { |batch| puts(batch.id) }
  break unless page.next_page?
  $stdin.gets
  page = page.next_page
end
```

The batches on a page live in `page.data`, so `page.data[0].id` would give just the first ID.

**Step 2: Stream with a silence limit.** A stream that has started fails after 5 minutes without data by default. That is a long wait at a terminal, so this call lowers `stream_idle_timeout`, which is in seconds.

```ruby
stream = anthropic.messages.stream(
  max_tokens: 1024,
  messages: [{role: :user, content: "Say hello there!"}],
  model: Anthropic::Model::CLAUDE_OPUS_5_6,
  request_options: {stream_idle_timeout: 30}
)
stream.text.each { |text| print(text) }
```

The option can go on the client instead, and `nil` means no idle limit.

**Step 3: Decide whether to add `timeout`.** The separate `timeout` option, also in seconds, can be set for all requests with `Anthropic::Client.new(timeout: 20)` or for one with `request_options: {timeout: 5}`. In either place it also ends a stream that runs longer than the value, even one still producing text. This tool shares one client between listing and streaming, so a client-level `timeout: 20` would stop the reply at 20 seconds.